Kenji is a contractor who inherited a half-finished Windows program that uses the Zoom Meeting SDK. In the project's properties he finds a dropdown of similar-looking multi-threaded options and cannot tell which one belongs to his test builds and which to the build he will deliver.

That dropdown is Runtime Library, under C/C++ → Code Generation. The Meeting SDK Windows reference in the Zoom plugin, the partner-built Claude plugin in Anthropic's knowledge-work-plugins repository, sets it per configuration in its Visual Studio template:

- Debug: Multi-threaded Debug DLL (/MDd)
- Release: Multi-threaded DLL (/MD)

Both choices are DLL variants, and the switches differ only by the trailing lowercase `d` on the Debug one. To match the template, Kenji selects the Debug configuration and picks /MDd, then switches to Release and picks /MD.